Stored monthly recaps in Claude disappear from view once memory is switched off, yet they are still saved. A Free, Pro, Max or Ultra user who wants these usage summaries removed rather than hidden needs a different control, and there is no need to turn memory back on to use it. That control is "Delete stored reflections," found on the Reflect page and usable in either memory state.